**Q: Two laptops in our office updated Claude Desktop in late December 2026, and they report different Claude Code versions, 2.1.354 and 2.1.355. Is one of them broken?**

Probably not, because two builds carry the date December 22, 2026. Claude Desktop v19.56994.0 reached some computers first and bundled Claude Code 2.1.354. Claude Desktop v19.56994.1 bundled Claude Code 2.1.355. The release notes for 19.56994.1 cover both builds, so that is the entry to read for either laptop.

A similar pairing followed on December 24, 2026. Claude Desktop v20.3155.0 bundled Claude Code 2.1.358, and its notes are listed under v20.3155.1.